"How is my welcome sequence performing?" is the kind of question a beehiiv publisher might ask, and the same question can be put about another automation. Answering it means locating where subscribers stop engaging or leave, then explaining the reasons. In the Beehiiv plugin on the Claude marketplace, which covers the beehiiv newsletter, podcast and community platform, that work belongs to the item named automation-dropoff.